**My custom skill ZIP for Claude has the right folder layout, so the skill itself is valid, correct?**

A correct layout only tells you the archive is shaped properly. It says nothing about what is in the skill. To check the contents, you have three options. You can run `skills-ref validate`, which tests the `SKILL.md` frontmatter against the Agent Skills specification, the standard that skills follow. You can run `claude plugin validate` when the skill lives inside a plugin folder. Or you can ask Claude to review the skill folder against the Agent Skills specification at agentskills.io/specification. Run one of these checks before you upload the ZIP.